The validation snapshot in the Meeting SDK Android Guide lists the material the guide was checked against, and one entry names crawled documentation paths. Those paths included `get-started`, `integrate`, `start-join-mtg-webinar`, `default-ui`, `custom-ui` and `resource/error-codes`. The guide is part of the partner-built Zoom plugin for Claude, found in the GitHub repository anthropics/knowledge-work-plugins, and it addresses Zoom Meeting SDK integration on Android.